A sound designer has finished her part of an animated series and moves on to a commercial at the same studio. The scheduling tool should take her off the series team in Claude Enterprise without touching her account.

The Admin API handles this with `DELETE /v1/organizations/rbac_groups/{rbac_group_id}/members/{user_id}`. It removes one person from one group, and she remains a member of her organization. The Enterprise Admin API key must have the `write:rbac_groups` scope. A successful request returns:

```json
{
  "rbac_group_id": "rbac_group_01UvWxYzAbCdEfGhIjKlMn",
  "user_id": "user_01AbCdEfGhIjKlMnOpQrSt",
  "type": "rbac_group_member_deleted"
}
```

The tool should handle two errors. A 404 comes back when the user is not in the group, for example if a producer already removed her. A 400 comes back for `scim` groups, because their membership is managed in the identity provider. Group endpoints are available to Claude Enterprise organizations and not to Claude Console ones.